When a repository holds the agent definition and one automated loop is the agent's owner, that loop simply wants its push to land. Claude Managed Agents allows this: the update can be applied with no comparison against the agent's current version. The cost is that a concurrent update gets overwritten without warning, since the most recent wins and no error reaches either caller. A CI script or similar hand-rolled sync loop gets this behavior by leaving the optional `version` out of `agents.update()` (`POST /v1/agents/{id}`).